**Encryption at rest for Claude Desktop on Claude for Government**

Claude Desktop on Claude for Government applies no encryption of its own to the conversation files it saves on a device. Whether they are encrypted at rest depends on the workstation's full-disk encryption, such as BitLocker, FileVault, or LUKS. The operating system encryption that protects connector credentials does not extend to conversation content. After a crash, the application data directory, the local folder where the app stores conversations, can also contain an unencrypted crash dump, and that dump can hold conversation text or a credential.